`ant auth logout` removes the stored credentials of the active profile in Claude's `ant` CLI, meaning the profile that commands use when they name none. The profile's organization and workspace settings survive. Adding `--all` goes much further: the tokens are revoked on the server, and every profile and credential is removed, along with those organization and workspace settings.

```bash
ant auth logout
ant auth logout --all
```